Two developers on one team compare notes. After a container restart, Ade has to enter his client secret again, while Ingrid's is still there. Both run the same MCP testing image, and Ade wonders where the value is supposed to be saved.

The difference is a volume. A container has no OS keychain, so the MCP Inspector in Docker picks its secret store according to whether `/home/node/.mcp-inspector` has a volume mounted. With no volume, as in Ade's case, secrets are held in memory for the session only and do not survive a restart. Ingrid runs with `-v mcp-inspector-data:/home/node/.mcp-inspector`, so her secrets go to `secrets.json` on the volume, with file mode `0600`, and survive restarts.

If Ade adds the volume, he should supply an encryption key as well: without a key, `secrets.json` is plaintext.